**Q: First time writing up a `/claude-api hillclimb` result. Should I include example outputs, and if so, how many and which?**

Include two or three before/after transcript pairs. A pair is one eval prompt shown twice, side by side: the Claude app's transcript at baseline and its transcript under the winning version. Holding the prompt constant lets a reader see the quality change directly instead of taking the score on faith.

Choose cases that illustrate the behavior your changes were aimed at. If a round rewrote a tool description, for instance, pick a prompt where that tool comes into play and the two transcripts differ. The pairs go in the short final report next to the scores, while `report.html` remains the place for per-case detail.